**Is `usage` in `message_delta` per event or a running total?**

*Writing a token meter for streamed Claude calls. Since the event is called a "delta", I figure each one reports only the new tokens.*

The name is misleading here. In a Messages API stream, the token counts in the `usage` field of a `message_delta` event are cumulative. A stream can contain one or more `message_delta` events, and each count already includes what earlier ones reported.

Suppose one event shows a count of 40 and a later event shows 95 for the same count. The figure so far is 95, not 135. Have your meter overwrite its stored value with the latest one instead of adding.